A platform architect has three departments asking for AI automation: developers, researchers, and the help desk. He has to decide whether to build each a separate setup or give them one common foundation.

Deepgram, a company that builds speech models, took the shared route. According to Anthropic's Deepgram case study, its Claude workflows ran on the same skills and MCP infrastructure, which expanded its capacity to build and support its voice AI products across engineering, research, and customer support.

The two pieces did different jobs. MCP, the Model Context Protocol, connected Claude Code to the systems engineers already used, from Slack and Asana to GitHub and Grafana, with allowlists managed centrally under Claude Enterprise. Skills captured reusable work: a solution became a SKILL.md in the shared deepgram/agents repository, where the whole company could use and improve it.